**Q: I left Claude logged in on a laptop I don't have with me. Can I sign it out from here?**

You can terminate that session remotely. In Claude, click your profile icon in the bottom-left corner, open Settings > Account, and scroll to Active sessions ("Where you're logged in" in the updated Settings layout). Then:

1. Find the laptop's session.
2. Click the three-dot menu (⋮) next to it.
3. Select "Log out."
4. Confirm your choice in the modal that appears.

This logs the laptop out of your Claude account. There is one exception to know about: terminating the session does not log that device out of Claude Code.